The 3-statement-model skill, in Anthropic's financial-services repository on GitHub, sorts its audit checks for a completed model into numbered categories. They are 1, currency consistency; 2, balance sheet integrity; 3, cash flow integrity; 4, retained earnings; 5, working capital; 6, debt schedule; 6b, equity financing; 6c, NOL (net operating loss) schedule; 7, scenario hierarchy; 8, formula integrity; and 9, credit metric thresholds.